The Reports tag of the Zoom Meetings API holds 23 operations, according to the Meetings reference in the Zoom plugin for Claude (`partner-built/zoom-plugin/skills/rest-api/references/meetings.md` in the GitHub repository anthropics/knowledge-work-plugins). Every one of the 23 is a GET request, and every path begins with `/report/`. Paths are relative to the base URL `https://api.zoom.us/v2`. The reference mirrors the official Zoom API Hub OpenAPI document for Meetings, from which its methods and paths are generated.

```http
GET https://api.zoom.us/v2/report/daily
```